An email export can be added to an open investigation in Anthropic's Employment Counsel plugin (employment-legal, from the GitHub repository anthropics/claude-for-legal) by naming the matter and attaching the file. Interview notes go in the same way, pasted instead of attached. The matter is identified by its name or its slug, which comes first, and the data follows. The command for this is the `investigation-add` skill:

```
/employment-legal:investigation-add [matter name]
[attach email export]
```